To onboard new hires, a materials-science lab wants one paste-and-run snippet that creates its literature assistant, multi-line instructions included. Escaping newlines inside JSON made the first draft unreadable. A YAML heredoc (text written inline and fed to stdin) lets the `ant` CLI for the Claude API define the entire agent:

```sh
ant beta:agents create <<'YAML'
name: Research Agent
model: claude-opus-5-6
system: |
  You are a research assistant. Cite sources for every claim.
tools:
  - type: agent_toolset_20260401
    default_config: {permission_policy: {type: auto}}
    configs:
      - {name: web_fetch, enabled: true}
      - {name: web_search, enabled: true}
YAML
```

The `system: |` block carries as many lines as needed, and the closing `YAML` ends the body. Quoting the delimiter as `<<'YAML'` disables shell expansion inside it. The two web tools are on because a research agent needs the web; otherwise set both to false. Agents are a beta resource, and `beta:` sends the header automatically.